The group treasurer of a family-owned holding company is preparing a review of invested cash and of how the group's companies, outside accounts and user roles are organized. She asks her systems administrator whether Claude can reach those parts of Atlar, the treasury platform they use, or only bank balances. The administrator checks the Atlar connector's tool list in the Claude marketplace and finds eight relevant names. On holdings, portfolios and scenarios, the connector includes `query_holdings`, `query_holding_activities`, `query_portfolios` and `query_scenarios`. On entities, outside accounts, third parties and roles, it includes `query_entities`, `query_external_accounts`, `query_third_parties` and `query_roles`. The listing names investments as one of the areas Atlar unifies, alongside cash management, payments, forecasting and bank reconciliation.